**Am I right that when the likely cause is something we bought in, `inspection-to-capa` leads into a separate supplier workflow?**

Yes. The `inspection-to-capa` skill, Chain 2 of the Claude for Manufacturing plugin, produces a ranked list of candidate causes for a nonconformance rather than a single verdict. Where the leading candidate points at purchased material, the supplier-caused flag is raised. That flag is the trigger into Chain 5, `supplier-escape-to-alternate-source`. The condition is tied to the leading candidate in the ranking, so it is the top-ranked cause pointing at purchased material that raises the flag.